**Q: I've got an agent working on a project over many separate sessions. Am I right that Anthropic's memory tool would let it pick up what it learned earlier, without me stuffing everything back into the prompt?**

Yes, that matches what the tool is for. The memory tool on the Claude Developer Platform lets Claude keep information in files outside the context window, in a directory that persists across conversations. Anthropic lists three things this allows an agent to do: build up knowledge bases over time, maintain project state across sessions, and reference previous learnings.

None of these requires keeping everything in context. For a multi-session project, the agent can save project state and learnings to its memory directory and consult those files in a later session.